Someone who wants a slide deck from Claude has two ways in: request it during any conversation with Claude, or begin from the Artifacts tab. Decks got this entry point of their own after they turned out to be among the most frequent things people produced with Claude Design, Anthropic's visual communication tool. The starting point is named Claude Slides.